A habit-tracking app has a TypeScript server, and its creator wants it to send users a short encouraging note written by Claude. Her first guess at the package name was plain `anthropic`, the Python name, and she needs the right one for npm.

The Anthropic TypeScript SDK for the Claude API is published as `@anthropic-ai/sdk`:

```bash
npm install @anthropic-ai/sdk
```

A basic request imports the default export, constructs a client and awaits `client.messages.create`:

```typescript
import Anthropic from "@anthropic-ai/sdk";

const client = new Anthropic();
const message = await client.messages.create({
  model: "claude-opus-5-6",
  max_tokens: 1024,
  messages: [{ role: "user", content: "Write a note for someone on day ten of daily walks." }]
});
console.log(message.content);
```

The model ID `claude-opus-5-6` picks Claude Opus 5.6. The token field is spelled `max_tokens`, with an underscore, even in TypeScript. The reply arrives in `message.content`.